Writing a smoke test for a crossword-clue generator in Python, a developer wants to see which part of the studio's Claude account a key belongs to. He considers dropping the SDK for a bare HTTP call just to see response headers.

The Python SDK exposes headers through `with_raw_response`, so no detour is needed. The header to read is `anthropic-workspace-id`, the `wrkspc_`-prefixed ID of the workspace that the key resolved to:

```python
import anthropic

client = anthropic.Anthropic()

response = client.messages.with_raw_response.create(
    model="claude-opus-5-6",
    max_tokens=1024,
    messages=[{"role": "user", "content": "Write a clue for OTTER."}],
)
workspace_id = response.headers.get("anthropic-workspace-id")
print(f"Workspace ID: {workspace_id}")
```

Set `ANTHROPIC_API_KEY` to a key scoped to a single workspace, not to an Admin API key. The output of this Messages API call looks like `Workspace ID: wrkspc_01JwQvzr7rXLA5AGx3HKfFUJ`. The header is missing when a request fails before authentication completes, such as a 401 error.